**The review viewer in skill-creator**

The review viewer is the part of the skill-creator plugin for Claude Code that brings your own judgment into a skill evaluation. It opens an HTML report in which you inspect each output from the test runs. You record qualitative feedback in that report, and the next iteration of the evaluation loop reads what you wrote.